**How to start a form-extraction project with Claude on Microsoft Foundry**

These steps suit a developer who wants Claude to pull the filled-in values out of photographed order forms and who reaches Claude through Microsoft Foundry.

1. **Use the Messages API.** On Microsoft Foundry, vision (Claude's ability to interpret images) is available through the Messages API, and it covers all models.

2. **Choose a model without looking for a vision edition.** Every Claude model accepts images, so reading forms does not narrow the choice.

3. **Send each form as an `image` content block.** The block names a source for the image. Claude defines three source types: base64-encoded data in the request body, a URL reference, and a Files API `file_id`. Placing the image before the text of the instruction is the preferred order.

4. **Know where the source type is restricted.** Amazon Bedrock, Amazon Bedrock (bedrock-runtime), and Claude Models on Google Cloud (Google managed) take base64 sources only. Microsoft Foundry is not listed with that restriction, and neither are the Claude API, Claude Platform on AWS, or Claude Models on Google Cloud (Anthropic managed). A project that may later move to one of the three restricted platforms will need base64 there.

5. **Study existing techniques before writing prompts.** The Claude cookbook has a multimodal recipe at https://platform.claude.com/cookbook/multimodal-getting-started-with-vision. It collects tips and best-practice techniques for vision work, and extracting content from forms is one of the tasks it addresses, along with interpreting charts.

6. **Check the inputs and the results.** Text on a form should be legible and not too small, and the extracted values should be reviewed, particularly for high-stakes uses.